Sign in to claude.ai as primary owner or organization owner when a tool needs Compliance API access to just your own organization in a Claude Enterprise tenant. Go to `claude.ai/admin-settings/api-access`, which is **API** under **Organization settings**, and look for **Keys**. From there, **Create key** asks for a name and the scopes (permissions) to grant, and **Create** finishes the job. The result is a Compliance Access Key limited to that single organization.